Support for computer use doesn't mean every tool version is accepted. On Claude Models on Google Cloud (Anthropic managed) the feature is available, while the full set of accepted versions remains unconfirmed. One outcome is known for Claude Opus 5.6 and Claude Sonnet 5.6: `computer_20251124` is rejected by both. An integration that switches to either model on this platform has to replace that identifier with `computer_toolset_20260801`.